An in-house counsel has meetings lined up with tax, finance and HR about hiring abroad. He does not want to arrive saying only that they should be involved; he wants the actual questions in hand.

The plan produced by the international-expansion skill, part of the employment-legal plugin in Anthropic's claude-for-legal repository, contains them. Its "EOR vs. Entity" section, where EOR means employer of record, carries the Step 2 framing: a table, a permanent establishment (PE) risk flag if applicable, and questions for the CFO and tax.

The stakeholder section, titled "Who needs to be looped in — and what to ask them", lists the Step 3 questions for tax counsel, Finance / Payroll and HR / Total Rewards, each with a question count. For outside counsel it includes the full Step 4 briefing request, which is the agenda for that engagement.